**Q: Tasks are part of core MCP, right? I remember them from the 2025-11-25 spec.**

They were in that release, but only as an experimental feature. SEP-2663, the Tasks Extension proposal created on 2026-04-27, removes the `tasks` feature of the Model Context Protocol (MCP) `2025-11-25` specification from the core protocol and moves it to an official extension, identified as `io.modelcontextprotocol/tasks`. The experimental version served as a stopgap until MCP's extension mechanism was available. Once extensions were formalized, tasks could move there, with a redesign along the way. The proposal has Final status and does not reflect later changes, so check the current MCP specification and its changelog for where tasks stand now.